**How do I tell "the backup said no" from "the backup was busy"?**

*Our on-call runbook needs a step for refusals that get past server-side fallback (beta) on the Claude API.*

Two response fields separate the cases: `usage.iterations` and `stop_details`.

Look first for a `fallback_message` entry, the most likely cause. On a response that is still a refusal, it means a fallback model ran and also declined. The runbook action is to rephrase the request.

Next, see whether `recommended_model` names a model. If it does, that model was rate limited or overloaded. The action there is to send the request straight to the named model, or to raise its rate limits.